Audit reports on evals are not report cards. After someone checks the soundness of an eval that scores Claude models, prompts or configurations, the report handed back surfaces things worth a second look and does not grade the author's work. The reason is a gap in knowledge: the author almost always has context the auditor lacks, such as a constraint, a deadline or a trade-off made on purpose.